A script that needs a definite answer about whether Claude is on in a Slack channel, and a definite guest policy, can't count on the default read in the Claude Tag API. That read returns stored values, so either setting comes back as `null` whenever the channel or workspace leaves it unset, and treating that `null` as "off" would be a mistake. The read in which `enabled` and `guest_policy` always hold a value is the one sent with `include_inherited=true`. The API is in beta and open only to Claude Enterprise organizations.